An access token can't read a message in the organization that carries a platform's customers' traffic, and repeating the request won't change the 404 error that results. This is one of two cases in Enterprise Frontier Safeguards (EFS) on Claude Platform where retrying doesn't help. The second is wider and covers both credential types: no key and no access token can read a message from a workspace that is linked to a user profile, or that was linked to one earlier.